Whatever the forum, a breach of fiduciary duty matter concerning a Delaware entity is charted by default under Delaware's formulation rather than the plain baseline of fiduciary duty, breach and damages. Delaware is described as holding the most-developed body of fiduciary-duty law, with *Aronson v. Lewis*, *Cede & Co. v. Technicolor* and *In re Trados* as the named cases. This default is an instruction to Claude in the civil mode of the `claim-chart` skill, part of the litigation-legal plugin in Anthropic's claude-for-legal repository.